Passing a request onward from an Anthropic SDK middleware takes one call, and the form depends on the language. Two languages pass a second argument: C# uses `next(request, cancellationToken)` and Java uses `nextClient.execute(request, requestOptions)`. Ruby writes `call_next.call(request)` and Rust writes `next.run(request)`. The rest invoke the handler directly: `$next($request)` in PHP, `next(req)` in Go, `next(request)` in TypeScript, and `call_next(request)` in Python. The thing being invoked in every case is the next handler.